A software engineer at a small events company wants the words that people say in her company's Windows video app to appear on screen as text while they speak. She would rather start from working code than from a blank file.

Anthropic's knowledge-work-plugins repository on GitHub holds a partner-built Zoom plugin, a Claude plugin for planning, building and debugging Zoom integrations. Among its Video SDK examples for Windows is one titled "Live Transcription", at `partner-built/zoom-plugin/skills/video-sdk/windows/examples/transcription.md`. It gives C++ code for real-time speech-to-text transcription.

The example also points to an official sample, `VSDK_TranscriptionAndTranslation`, which lives in Zoom's videosdk-windows-rawdata-sample repository at github.com/zoom/videosdk-windows-rawdata-sample. The engineer can read the plugin's C++ example first and then open Zoom's sample to compare the two.